**Q: iOS Zoom Meeting SDK won't join a meeting. What should I collect before debugging?**

Three things, going by the iOS pointers page (`references/ios.md` in the meeting-sdk skill) of the partner-built Zoom plugin in Anthropic's knowledge-work-plugins repository. First, record the version of the Meeting SDK that your app uses. Second, capture the return codes from both the init step, where the SDK is initialized, and the join step. Third, check for confusion between the meeting number and the meeting UUID, two identifiers that can get mixed up, and note which one your code is using. The page gives this list specifically for join failures in an iOS Meeting SDK app.